Having Zoom write Video SDK cloud recordings to an S3 bucket starts with a setting in the Developer account web portal. From Account Settings, the customer opens General and then Communications Content Storage Location, turns on the toggle found there, and proceeds through Manage Storage → Add Storage. That toggle is labeled Bring Your Own Storage, the feature abbreviated BYOS, and the Zoom plugin for Claude describes these clicks as its enabling step.